**Q: Say Schwab shows one beneficiary on an account and Addepar shows another. What happens in the estate brief?**

Claude is told to stop and ask the advisor. The estate-and-tax-brief skill in Anthropic's Claude for Financial Advisors plugin notes that the custodian, the portfolio platform and the alts (alternative investment) platform can each report titling or a beneficiary for the same account. When two of them disagree about what is actually on file, the skill treats it as a material conflict and raises it as a blocking question. Picking one value silently or footnoting the discrepancy is ruled out. This case concerns systems contradicting each other about present-day fact, which is different from comparing an account against what the estate plan intends.